The tax-season-organizer skill in Anthropic's small-business plugin includes a rule for uploaded CSVs whose columns don't match the expected names. The skill lists columns to look for in profit and loss, PayPal and Stripe exports, such as `Name` and `Amount` in a PayPal file, and notes that names vary by export. If the columns don't match, Claude is told to ask the user to identify two of them: the payee name column and the amount column.